Traces from the Claude for Office add-in reach Malik's shared collector, but the collector sorts incoming data by team and environment labels, and these traces carry neither. He manages observability for several departments and needs each trace tagged.

The `otlp_resource_attributes` key solves this. It goes in the bootstrap response, the per-user JSON that an admin-hosted endpoint returns to the add-in at startup:

```json
"otlp_resource_attributes": "team.name=platform,deployment.environment=prod"
```

The value uses the `key1=value1,key2=value2` format, matching the standard `OTEL_RESOURCE_ATTRIBUTES` variable. The add-in merges these attributes into the OpenTelemetry Resource on every span it sends. The `claude-for-msft-365-install` plugin's bootstrap command recommends the key when a collector requires specific resource attributes for routing or attribution. Because the response is per user, Malik's endpoint can return a different `team.name` value for each department.